Omar is the only developer at a small travel startup, so no teammate can look over the pricing rewrite that Claude Code produced while he was away. The change matters to the business, and he wants another reviewer before he ships it.

Claude Code can give him a cold second opinion. He opens a fresh session or a sub-agent and has it review the changed code with no memory of how the code was built. This is the same sub-agent code review used before a pull request, pointed at an unsupervised run.

It works because the fresh reviewer has no stake in the approach and catches what the original run talked itself past. A cold second opinion is recommended for anything that matters, alongside reading the diff himself.